`false` is one of the values that the `openTelemetry` argument of the Anthropic PHP SDK's `Anthropic\Client` accepts. Where an array configures OpenTelemetry tracing, `false` turns spans off, and it does so for the client being constructed. A span is OpenTelemetry's record of one operation within a trace, so the client below makes its Claude API calls without the SDK producing such records.

```php
use Anthropic\Client;

$quietClient = new Client(openTelemetry: false);
```